**Q: I need short company write-ups for a pitch book and a buyer list, a page or two each. Which Claude Skill does that?**

Use the strip profile/business overview creation Skill in Claude for Financial Services. It creates concise 1-2 page company summaries for pitch books and buyer lists, with key metrics and investment highlights.

Its key outputs are a company profile presentation with an executive summary, a business overview document with key metrics and positioning, and an investment thesis summary with growth drivers and risks.

For public company fundamentals, the suggested sources are FactSet, CapIQ, or Daloopa. For private company fundamentals and developments, the suggested source is PitchBook. Access is restricted: the Skill is in research preview for Claude for Financial Services users who sign up on the waitlist.